**Am I right that a scheduled Anthropic deployment run can begin a little after its listed time, rather than exactly on it?**

You are right. According to the documentation for the `anthropic_beta_deployment` data source in the Anthropic Terraform provider, each scheduled fire of a deployment is offset by a small per-schedule jitter. As a result, a run actually starts at or shortly after the time listed for it in `schedule.cron.upcoming_runs_at`, the list of up to 5 upcoming cron occurrences. To see when the most recent scheduled run actually started, read `schedule.cron.last_run_at`, which stays null until a scheduled run completes.